**`session.thread_status_idle`**

`session.thread_status_idle` is an event in Claude Managed Agents (beta) multiagent sessions that marks a thread, one agent's isolated event stream, as idle. It covers two situations: the thread is awaiting input, or it has paused at the budget that all of the session's threads share. The payload holds `session_thread_id`, `agent_name` and `stop_reason`. Inspect `stop_reason` to learn the cause; `budget_reached` identifies the budget pause. The field has the same shape as `session.status_idle.stop_reason`.